**What comes back after creating an external key**

After a successful Create External Key call in the Claude API (beta), the response describes the new config: its identifier (`id`), whether a workspace uses it (`attachment`), its KMS provider details (`provider_config`), its residency (`geo`), its label (`display_name`) and its timestamps (`created_at`, `updated_at`). A null `user_profile_id` means the key is bound to no user profile. The object is marked `type: "external_key"` and is named `BetaExternalKey`.